"What can I actually put a ceiling on?" asks a developer whose construction-bid agent, built on the Claude API, sometimes runs far longer than planned while pricing materials.

A Claude task can be limited in three units. Each unit has a stop, which the code or the API enforces and Claude cannot see, and a signal, which Claude can see and nothing enforces.

- **Tokens:** the stop is `max_tokens`, applied by the API to one response. The signal is a task budget, counted across the loop.
- **Calls:** the stop is a cap on calls per task, kept by the code. The signal is a last-call message.
- **Seconds:** the stop is a task timeout, kept by the code. The signal is the elapsed time shown to the model.

The developer picks the unit that matches why the bids run long and uses its stop and signal together.